A product counsel reviewing a chatbot launch wants to know where AI projects most often slip out of line with a company's own rules, so he can look there first.

Four common kinds of drift appear in the aia-generation skill, which drafts AI impact assessments in the ai-governance-legal plugin of Anthropic's claude-for-legal repository. Drift here means a mismatch between a use case and the company's AI policy.

1. The policy prohibits AI use in a category, and this use case is in that category. The instruction is "Stop."
2. The policy requires human review, but the deployment has no human step. The design needs to change.
3. The policy requires disclosure to affected parties, but the disclosure mechanism hasn't been built.
4. An approved vendor list exists, and this vendor isn't on it. A procurement step is required.

Claude flags each mismatch it finds.